**`page` and `next_page` in List Skills**

`page` is the optional query parameter that selects a page of results from the Claude API's beta List Skills endpoint (`GET /v1/skills`). Its value is a string token, taken from the `next_page` field of the previous response. If `next_page` is `null`, no more results are available. In this example, the shell variable `NEXT_PAGE` holds the token copied from the earlier response:

```bash
curl "https://api.anthropic.com/v1/skills?page=$NEXT_PAGE" \
    -H 'anthropic-version: 2026-10-21' \
    -H "Authorization: Bearer $ANTHROPIC_API_KEY"
```